**Where older computer use tools still work**

Existing computer use code written for `computer_20251124` keeps working on Amazon Bedrock with Claude Opus 5.5, Claude Sonnet 5.5, Claude Fable 5.2 and Claude Mythos 5.2. The two 5.2 models refuse that version on any other platform, and the two 5.5 models refuse it on Google Cloud and the Claude API. The older `computer_20250124` fails everywhere with Sonnet 5.5, Fable 5.2 and Mythos 5.2. The replacement is `computer_toolset_20260801`, the sole accepted option for Opus 5.5 and Sonnet 5.5 on the Claude API and Google Cloud, and one that Fable 5.2 and Mythos 5.2 accept wherever computer use is offered.